**Java backend, TypeScript frontend server, one Rust worker. Package names for Claude Platform on AWS?**

For your three:

- Java: `com.anthropic:anthropic-java-aws`
- TypeScript: `@anthropic-ai/aws-sdk`
- Rust: `anthropic --features aws`

Should other languages join the stack later, C# uses `Anthropic.Aws` and Go imports `github.com/anthropics/anthropic-sdk-go/v2/aws`. All five of these names differ from their Amazon Bedrock counterparts.

PHP and Ruby are the exceptions. PHP's `anthropic-ai/sdk` and Ruby's `anthropic` keep the package name they have on Amazon Bedrock, so no dependency rename is involved there. The platform-specific SDK client for Claude Platform on AWS is in beta.